Request volume jumped in September at a game studio where writers, build scripts and a dialogue generator all call Claude. The platform engineer wants to know who or what sent the most calls.

Grouping by `actor` in the Usage and Cost Analytics API (beta) answers this. The actor is the identity a request is attributed to, such as a user, a service account, or an API key itself. Setting `order_by="requests"` ranks by call count, where the default would rank by total tokens. With the Python SDK:

```python
client = anthropic.Anthropic()

rows = client.beta.organization.analytics.usage.list(
    starting_at="2026-09-01T00:00:00Z",
    ending_at="2026-10-01T00:00:00Z",
    group_by=["actor"],
    order_by="requests",
    limit=25,
)

for row in rows:
    print(f"{row.group.actor}: {row.usage.requests}")
```

Here `limit=25` sets only the page size. The SDK fetches the remaining pages as the loop reads, so a top-25 report has to stop the loop itself.